**`option.WithFederationTokenProvider()` in Go, and the other SDKs' names**

`option.WithFederationTokenProvider()` is where the Anthropic Go SDK accepts an Okta token for Workload Identity Federation, which exchanges that token for Claude API access. Every other SDK names the option in its own way:

- Python: `identity_token_provider`
- TypeScript: `identityTokenProvider`
- PHP: `identityProvider`
- C#: `IdentityTokenProvider`
- Java: `IdentityTokenConfig`
- Rust: `.identity_token()`

Where the option takes a provider, the SDK calls it whenever the Anthropic access token approaches expiry.